Mark Gilbert, CEO and Co-founder of Zocks, the AI meeting assistant for financial advisors, was quoted in Anthropic's Claude for Financial Advisors announcement. He said the expanded collaboration between Claude and Zocks "brings together data and personal client context that used to be fragmented across sources and systems." Gilbert also said it gives enterprise firms greater flexibility to build AI workflows around how their advisors actually work.